Quick write, the Claude Desktop feature for dictating into other apps, announced in beta on December 17, 2026, is switched on from the app's settings. A user opens Settings > Desktop app in Claude Desktop, finds the Quick write heading, and turns on Dictate anywhere. On macOS there is one more step: the user allows Accessibility and Microphone access when asked.